**Q: I assumed Claude Tag always uses some shared bot login. So if I DM Claude and ask it to send an email, it goes out from the bot, right?**

No. In a Claude Tag direct message (DM), Claude runs on your own Claude account and uses your own connectors, the links that give it access to your tools. That is how it can read your calendar, email, and files. It also means that anything Claude does in those tools happens under your name, so an email it sends from a DM is sent as you. Review the message or the edit before you let Claude send or change anything.